A Claude Code session that refuses to start after the update to 2.1.354 may be holding a login from another organization. Running these two commands, logout first, resolves it:

```bash
claude auth logout
claude auth login
```

Only some such sessions are affected. The cause is the 2.1.354 change to `forceLoginOrgUUID`, which has this effect in combination with `forceRemoteSettingsRefresh`.